**Approved, but the command still can't see the file**

On his Mac, firmware developer Diego approves a shell command that reads a file from a mounted drive, and the read fails anyway. A colleague in another department has no such trouble reading files in her home folder.

Both have `blockReadsOutsideWorkingDirectories` set in Claude Desktop (1.46388.1 or later, with Claude Code v2.1.257 or later). Where the sandbox from `allowedWorkspaceFolders` or `allowedEgressHosts` is running in a Code session, this key also hides the home directory and similar locations, such as other users' home folders and mounted volumes. A sandboxed command can't read a hidden location, even after the user approves it.

His colleague's administrator listed `~` in `allowedWorkspaceFolders`. An allowed root that is or contains the home directory, such as `~` or `/Users`, leaves the home directory readable, so administrators should list folders below it.